**Q: After `claude --teleport`, I assumed my terminal and the cloud session stay in sync. But the Claude mobile app shows none of my new work. Why?**

They don't stay in sync. Teleporting gives your terminal its own copy of the Claude Code cloud session. Whatever you do there afterward stays local, so it doesn't appear in the cloud session on claude.ai or in the Claude mobile app.

To keep steering from your phone, start Remote Control in the local session:

```
/remote-control
```

Remote Control lets you reach a session that runs on your own machine from your phone or browser. After teleporting, that local copy is where your new work is happening.